`https://auth.claude.com/v1/oauth/token` is the token endpoint for refreshing a customer's OAuth tokens in Claude Platform Linked billing (beta). No SDK covers `auth.claude.com`, so you POST to it over HTTP. The JSON body carries the refresh token, your `client_id` and a client assertion, which is a JWT from your identity provider for the app's **Expected audience**, set up as the app's client authentication. This Python call has no failure handling:

```python
import httpx2  # comes with the Anthropic SDK

response = httpx2.post(
    "https://auth.claude.com/v1/oauth/token",
    json={
        "grant_type": "refresh_token",
        "refresh_token": refresh_token,
        "client_id": "clid_01ABcDeFgHiJkLmNoPqRsTuV",
        "client_assertion_type": "urn:ietf:params:oauth:client-assertion-type:jwt-bearer",
        "client_assertion": client_assertion,
    },
    timeout=10,
)
```